`never expanded toward a remote server` is the phrase to search for in a Claude Code debug log when checking whether an MCP (Model Context Protocol) server references a protected credential. Claude Code writes such a line, naming the variable, when a remote server's `url` or `headers` references a covered credential variable that you have set, such as `ANTHROPIC_AUTH_TOKEN`. Produce the log with this command and then search the file it writes:

```bash
claude --debug-file /tmp/claude-debug.log
```